**Q: Our alert for refused repository settings on the Claude Code self-hosted runner went quiet after an upgrade. Did the refusals stop?**

Don't assume so, because the wording of the error changed. In Claude Code 2.1.354 (December 21, 2026), the self-hosted runner's error for a refused repository setting was rewritten to name the file and the entry that it refused. An alert that matches the old text needs updating. Have it look for this string instead:

```text
[runner:session] repo-committed
```

When the updated alert fires, the error message itself tells you which file to open and which entry in it was refused.